**Q: What's with the odd caption under the lever table in my Claude API cost report?**

The caption, "ranked by savings ceiling, not application order.", prevents one specific misreading. The ranked shortlist in a Claude API cost-optimization report sorts levers (candidate cost-cutting changes) by their savings ceiling, and someone skimming it could take the rows as the sequence for applying diffs.

The two orders can differ. A tradeoff such as a model change may hold the top row because its ceiling is the highest, yet changes are applied with free wins first, effort and budgets next, and model last. Read the shortlist to see where the money is, and read the numbered proposed changes for the sequence. Keep the caption when you write a report yourself.